**A teammate keeps some plugins in a personal marketplace and asked me whether admins can fetch those files by API, and whether it would be logged. What should I tell her?**

Tell her yes on the first point and "not always" on the second. In a Claude Enterprise organization, a key with any of `read:plugins`, `read:org_audit` or `read:compliance_org_data` can use the Plugins API to download the files of plugins in members' personal marketplaces. That access extends to files that claude.ai's admin settings do not show. The `read:compliance_org_data` scope grants these reads while the Compliance API is on.

As for logging, the Compliance API Activity Feed can record such downloads, but a record is not guaranteed, so a missing entry does not show that no download happened.